Bio Research is a plugin listed in the Claude marketplace. It connects Claude to preclinical research tools and databases, and its listing names three kinds of work that these cover: literature search, genomics analysis and target prioritization. The stated aim of the Bio Research plugin is to accelerate early-stage research and development (R&D) in the life sciences.